# How to set data residency on a new Claude API Workspace

The `data_residency` object in a Create Workspace request (`POST /v1/organizations/workspaces`) covers two separate matters: where the Workspace's data is stored, and which inference geos its requests may use. Work through its three fields in order.

**1. Choose the permitted inference geos.** Set `allowed_inference_geos` to the string `"unrestricted"` to allow all geos, or to an array of specific ones. The array can contain `"global"` and `"us"`. When the field is omitted, `"unrestricted"` applies.

**2. Choose the fallback geo.** `default_inference_geo` is used for any request that omits the inference geo parameter. It takes `"global"` or `"us"` and defaults to `"global"`. If step 1 produced an array, the fallback has to be one of its members. That membership rule does not apply when the allowed value is `"unrestricted"`.

**3. Confirm the storage region.** `workspace_geo` names the geographic region for workspace data storage. The single accepted value is `"us"`, which is also what you get by omitting it. It cannot be changed after the Workspace exists.

This body permits both geos by name and sends unspecified requests to `"us"`:

```json
{
  "name": "Search team",
  "data_residency": {
    "allowed_inference_geos": ["global", "us"],
    "default_inference_geo": "us",
    "workspace_geo": "us"
  }
}
```

You can skip the object entirely if the defaults suit you. A request with no `data_residency` yields `"us"` for `workspace_geo`, `"unrestricted"` for `allowed_inference_geos` and `"global"` for `default_inference_geo`.